**OAuth apps** in the Claude Console is where setup of signing in with Claude, a beta option for MCP connectors, begins. There the developer creates a sign-in app, or opens the one that their product already uses, and then sets it up for the connector. A new app starts in testing, a state in which only its test users can sign in.